Yusuf's operations dashboard shows `[object Object]` in the status column for an encryption key record. He had assumed that the attachment status arrives as plain text, as the name and the geography do.

The data comes from the Claude API's Get External Key endpoint, `GET /v1/organizations/external_keys/{external_key_id}`, a beta organization endpoint that retrieves one external key config (a CMEK key record that workspaces attach to). In its example response, `attachment` is an object with a `type` field, while `geo` and `display_name` are strings:

```json
{
  "attachment": {
    "type": "attached"
  },
  "display_name": "prod-us-key",
  "geo": "us"
}
```

This excerpt shows three of the response's fields. Yusuf changes the status column to read `type` inside `attachment`, which gives `attached` for this example. The name column would show `prod-us-key` and the geography column `us`.